**Briefing: how Gate 3 discloses where a line's geometry came from**

The `rfq-to-quote` skill in the Claude for Manufacturing plugin classifies each quote line by geometry path, then shows the result to an estimator at Gate 3 before hours are derived. The display begins with provenance: the path that ran and the model's document reference, or the fact that features were hand-entered, or that no model was built and why.

Three paths add their own disclosures.

- **Path B** adapts a different prior part's model to the customer's drawing. The estimator sees the prior model and its version, each parameter *from → to* with its drawing view and zone, and that the prior model's version did not move. If the line fell back to C2, a build from the drawing, the fallback and its reason appear.
- **Path A** works from text alone. The display says that every dimension is `from_text` and that the line is a ROM (rough order of magnitude) only.
- **Path C1** imports a STEP file. The display says that the import is unverified and offers every feature as a reading to confirm.

A hand-entered feature list, which the skill offers when the CAD tool Fusion is not connected, is reviewed exactly like a model. It is prefilled from the drawing or the text as intake read it and is marked `origin: hand_entered`, `cad_backend: none`, `document_integrity: not_applicable`.

Provenance also runs down to each feature. Every modelled feature shows its dimension and the view and zone it came from, or the general note applied, so the estimator need not re-read the drawing. The drawing revision, tolerances with reading basis and source, stated and inferred datums, stock fit check, operation list, integrity result and `questions_for_estimator` complete the display.